If a member used Claude a few minutes ago and that activity is missing from a per-member table in the Claude government organization admin portal, a delay of one to two hours may be the reason. That delay is a property of the **Breakdown** tab (beta) on the **Analytics** page. The **Overview** tab does not share this one-to-two-hour lag.